Backfill and replay don't exist for Claude Managed Agents webhooks (beta). Anthropic delivers an event only to the endpoints that are subscribed to its type at the moment the event is emitted. Two kinds of events are lost as a result: those emitted before you subscribed to the type, and those emitted while your endpoint was `disabled`. Subscribing afterward or re-enabling the endpoint in the Claude Console doesn't bring them back. Add an event type to your endpoint before the first time you expect to need it.